**Anthropic.Bedrock 0.12.0: GA APIs and new toolsets**

Version 0.12.0 of the Anthropic C# SDK's Anthropic.Bedrock package, dated 2026-08-19, reported two changes together. The Files API and the Skills API were announced as GA (generally available). The release also added two toolsets, one for computer use and one for browser use.